**Is the list of Claude streaming event types fixed?**

*Writing an SSE parser for the Messages API. Plan: throw on any event type I don't recognize. Good idea?*

No, because the list can grow. The Claude API's versioning policy allows new streaming event types to be added, so a consumer of a Messages stream should cope gracefully with types it has never seen. A parser that throws on an unfamiliar name could break on a valid response once a new type appears.

Handle the events you know, such as `message_start`, `content_block_start`, `content_block_delta`, `content_block_stop`, `message_delta`, `message_stop`, `ping` and `error`. Then give the default branch a harmless behavior, for example logging the unknown event and continuing to read the stream.